The CockroachDB plugin for Claude Code has built-in safety hooks that act at two points. They validate SQL before it is executed, and they check SQL files after those files are edited. The plugin's listing in the Claude plugin marketplace gives the purpose of these hooks as preventing destructive operations and catching anti-patterns in work on CockroachDB clusters.